**Giving every Remote Control session the same settings in Claude Code**

To have all sessions launched by `claude remote-control` use a common settings file, pass that file on the command line. Editing the file afterward stops new sessions from starting, and restarting `claude remote-control` is what lets them start again. The option that does this is `--settings <file>`, which `claude remote-control` gained in Claude Code 2.1.321 (November 9, 2026).

```
claude remote-control --settings <file>
```